**Preparing the details for a plugin security report**

Steps to reproduce the problem, an account of its believed impact, the platform and Claude Code version in use, and the plugin version recorded in `.claude-plugin/plugin.json` are the details worth gathering before filing. Not every one is mandatory, since the request is to supply as many as the reporter can. This list belongs to the security policy of the Claude Security plugin for Claude Code and applies to vulnerabilities found in that plugin.